**Q: Part of our traffic uses `computer_20251124` and an advisor model. Can I tweak those captured requests and replay them on Claude Fable 5.2 to test preserved thinking?**

Not that traffic. On Claude Fable 5.2, a `computer_20251124` tool returns a 400 everywhere except Amazon Bedrock, and so does an advisor other than `claude-fable-5-2` or `claude-mythos-5-2`. A forced `tool_choice` or a non-default `temperature` can be converted before replay, but these two cannot be converted in a capture. To learn whether the traffic edits its history and invalidates `thinking` blocks, measure it on the model it runs on today, provided that model runs the preserved-thinking check, which only models with preserved thinking do.